**Troubleshooting patches from the Claude Security plugin**

These entries cover problems with patch jobs in the Claude Security plugin, which scans code for vulnerabilities in Claude Code and drafts fixes for Git repositories.

**A finding has a note but no patch.** An agent independent of the patch's author reviews every draft before delivery. It must be able to confirm that the patch addresses its single finding, introduces no new vulnerability, and leaves other behavior as it was. A short note in place of a patch means that the review couldn't vouch for all three points, and the note says why.

**`git apply` refuses the patch.** Open the patch's note, `F<n>.md`, which sits beside `F<n>.patch` in the report's `patches/` folder. Reading it is also the right first step before any attempt, because it holds the exact command, such as:

```bash
git -C "$(git rev-parse --show-toplevel)" apply CLAUDE-SECURITY-<timestamp>/patches/F1.patch
```

Give each patch a pull request of its own so that it can be reviewed and tested separately.

**You committed more work after the scan.** New commits don't rule out a scan report. The report stays usable for patches as long as the commit that was scanned is part of your current history. When that commit isn't in your history, accept the fresh scan that the plugin offers.

**You ran a triage, pulled, and now want patches.** Vulnerability Triage, the command that checks an existing list of findings against your code, has a stricter rule than a scan report. Its valid findings become patches when you accept the offer at the end of the triage. After a commit, a pull, or a branch switch, you have to start a new triage.